**Three kinds of request after a Linked billing app gets a new operator**

Picture three Claude API requests sent a short while after a Linked billing app (beta) has switched the service account that bills its customers. One carries a customer access token obtained before the switch, and it no longer bills the customer. Another authenticates as the former account, with the same outcome. The third authenticates as the replacement account and can bill linked customers. The exception to that third case is an app restricted to customers' own access tokens, which is the result of turning off operator-only authentication.